**Managed code review and the GitHub action**

Managed code review and the GitHub action are two ways to wire Claude into pull requests. Both are covered in Claude Code in Action, the Claude Academy course on long, hands-off Claude Code sessions. They appear in its material on automating repeat work, along with routines for scheduled prompts and headless mode for jobs in your own pipeline.